**Q: Which files go in the lib folder for a Zoom Video SDK Linux project?**

In the project layout shown by the Zoom plugin's `video-sdk/linux` skill (Anthropic's knowledge-work-plugins repository), `lib/zoom_video_sdk/` holds the SDK together with its Qt5 libraries. `libvideosdk.so` is the main SDK and comes from the SDK tarball. The skill marks `libcml.so` as required, describes `libmpg123.so` as the audio codec, and labels `cpthost` the host binary. Five Qt5 libraries complete the folder: Core, Gui, Network, Qml and Quick.

```
lib/
└── zoom_video_sdk/
    ├── libvideosdk.so
    ├── libcml.so
    ├── libmpg123.so
    ├── cpthost
    ├── libQt5Core.so.5
    ├── libQt5Gui.so.5
    ├── libQt5Network.so.5
    ├── libQt5Qml.so.5
    └── libQt5Quick.so.5
```